The genealogy service had settled its plan: the tool that turns old parish records into readable family histories would move from a previous Claude version to Claude Mythos 5.2. Its developer scanned for a document with only "Mythos" in the title, found none, and began drafting upgrade steps from scratch.

She can drop the draft. The guide for her target is the "Claude Fable 5.2 and Claude Mythos 5.2 migration guide," listed on the Claude Platform "Migration guides" page. It names both models because it serves both: a developer heading for Claude Mythos 5.2 reads it, and so does one heading for Claude Fable 5.2. If a teammate later moves another tool to Claude Fable 5.2, the same document applies. For Claude API updates along the way, she reviews the Claude Platform release notes.